A manufacturing company wants to try AI-built dashboards with its planning and finance teams first, then decide about everyone else. Kwame, an Owner of the company's Claude Enterprise organization, had been planning to email the other departments and ask them to hold off.

He doesn't need to rely on an email. On Enterprise plans, owners can restrict Claude Data to specific groups by using custom roles. Claude Data is the feature that turns plain-language questions about connected data into dashboards, data stories, short videos, and written summaries. Kwame uses custom roles so that only the planning and finance groups have it.

He manages Claude Data itself in **Organization settings > Artifacts**, under **Templates**. He also keeps a date in mind: on Enterprise plans it turns on by default on November 20, 2026, unless an owner has already saved a setting.